**REST and WebSocket in Simple Chat App compared**

The backend of Simple Chat App, a Claude Agent SDK demo in the GitHub repository anthropics/claude-agent-sdk-demos, offers two interfaces. Both come from one file, `server/server.ts`, which is the Express server for REST and WebSocket.

The REST API manages chats as records and has five endpoints:

| Endpoint | Purpose |
|---|---|
| `GET /api/chats` | List all chats |
| `POST /api/chats` | Create a new chat |
| `GET /api/chats/:id` | Get chat details |
| `DELETE /api/chats/:id` | Delete a chat |
| `GET /api/chats/:id/messages` | Get a chat's messages |

None of the five sends a message to the agent. Sending belongs to the WebSocket at `ws://localhost:3001/ws`, where every message is an object with a `type` field. From client to server, `{ type: "chat", chatId: string, content: string }` sends a message and `{ type: "subscribe", chatId: string }` subscribes to a chat. In the other direction, `{ type: "connected" }` means the connection is established and `{ type: "assistant_message", content: string }` holds the AI response.

Past messages appear in both interfaces. REST provides them at `GET /api/chats/:id/messages`, while the WebSocket delivers chat history as `{ type: "history", messages: [...] }`.

Four other files sit beside `server.ts` in the `server/` directory: `ai-client.ts` wraps the Claude Agent SDK, `session.ts` manages chat sessions, `chat-store.ts` provides in-memory chat storage and `types.ts` holds the TypeScript types.